**Worked Example: An MCP Maintainer Changes Employers**

Priya is a Maintainer of one component of the Model Context Protocol (MCP) project, and she has accepted a job at another company. Her manager raises four questions.

*Does the company keep her seat?* It does not. Membership in MCP technical governance is for individuals, so it is associated with Priya and not with the firm that employs her. The project reserves no seats for specific companies. The expectation on Priya is the one placed on all MCP maintainers: a strong bias towards MCP's design philosophy.

*Is she part of the MCP Steering Group?* As a Maintainer she is, because the Steering Group is formed by Maintainers, Core Maintainers and Lead Maintainers. A colleague who holds the Member role or the Community Moderator role is outside that group.

*How could that colleague advance, and what happens if Priya becomes inactive?* The place to look is the Contributor Ladder, the canonical definition of every MCP role. For each role it covers the requirements, responsibilities, privileges, advancement process and inactivity policy, and it is also where Member and Community Moderator are defined.

*Did MCP take over the copyright in her past contributions?* The project does not require that. Copyright in new contributions stays with the copyright holder, as independent works of authorship, and neither a contributor nor a copyright holder has to assign it to the project.